**I attach vaults with `vault_ids`, so I went looking for a matching `memory_store_ids` field on sessions. What am I missing?**

Memory stores attach differently. Vaults, which hold credentials, use `vault_ids`, but in Claude Managed Agents (beta) a memory store goes into the session's `resources[]` array as a typed entry:

```json
{
  "resources": [
    {"type": "memory_store", "memory_store_id": "<your store ID>"}
  ]
}
```

Timing matters here: this entry is accepted only at session-create time, so decide which store a session needs before you start it. A memory store is workspace-scoped memory that persists across sessions, and later sessions get it by including the same entry. One exception is an archived store, which can't be attached to new sessions.